**Handover memo: operating our Claude Managed Agents project**

Tomás, these are the things you will need in your first week with the repository.

Our agents and scheduled deployments are defined in files and synced to the Claude API with `ant apply`, so check that your `ant` CLI is version 1.30.0 or newer. CI runs `ant apply --yes .` after each merge to the default branch and commits `claude-lock.json`, the lockfile holding the ID of every resource we created. Avoid applying from your laptop while that job is running. We run one apply at a time, because `ant apply` stops a second run only when the same user starts both on the same machine with the same lockfile.

When you want to try one of the applied agents, open a session with it. Either entry point works: the `ant` CLI when you are at a shell, or a Claude SDK when the call belongs in a program. An agent created through `ant apply` is not tied to the CLI afterward.

If someone asks whether a scheduled job ran, go to that deployment's run history. Managed Agents retains a history of runs for a scheduled deployment. The lockfile will not help with that question, since it records resource IDs along with the organization and workspace.

For repetitive chores, script them. The `ant` CLI is suited to scripting and automation, and it is also usable from Claude Code. A safe first task for either is printing the full plan, which applies nothing and leaves the lockfile untouched:

```bash
ant apply --dry-run --verbose .
```

The `--verbose` flag adds unchanged resources and full field values. Your credentials must resolve to the organization and workspace recorded in `claude-lock.json`, as `ant apply` refuses any others.